**How to get oriented in tinyshop**

tinyshop is a small shop service that ships as example data for Claude Managed Agents, the runtime that Anthropic hosts for stateful, tool-using agents. These steps give a reading order for someone who meets the codebase for the first time.

1. **Find the folder.** Open the `anthropics/claude-cookbooks` GitHub repository and go to `managed_agents/example_data/pr_review/tinyshop`. The sample sits in the `pr_review` directory, under the example data for the Managed Agents cookbooks.

2. **Read the rules.** Open `RULES.md` before the code itself. It is the file that records the rules the code must keep.

3. **Learn the scope.** The service handles orders, payments and shipping, keeps a catalog and its stock, and also covers coupons, emails and reports.

4. **Locate the data.** Everything lives in memory in `tinyshop.store.Store`. The store can be written out as JSON and loaded back.

5. **See how the parts join.** Look at `tinyshop.app.build_shop()`, which is responsible for wiring the pieces of the shop together.

6. **Follow the entry point.** Start tracing behavior at `tinyshop.api.handle()`, because that function is the way into the service.

The four names to remember line up with four questions:

| Question | Where to look |
|---|---|
| What must the code obey? | `RULES.md` |
| Where is the data held? | `tinyshop.store.Store` |
| What connects the parts? | `tinyshop.app.build_shop()` |
| What is the way in? | `tinyshop.api.handle()` |